A knowledge manager at a logistics firm wants several narrow lists from Confluence: pages that use a certain macro, items that mention a colleague, and comments under one document. She needs to know what she can filter on. Confluence Query Language (CQL), used by Confluence's v1 search endpoints, has these fields according to the confluence plugin's API reference in Anthropic's claude-tag-plugins repository:

- `type`, with values `page`, `blogpost`, `comment`, `attachment`, `space` or `user`
- `id`, `title` and `text` (full-text)
- `space`, `space.key`, `space.title` and `space.type`
- `label`, `creator`, `contributor`, `mention`, `watcher` and `favourite`
- `parent`, `ancestor` and `container`
- `created` and `lastmodified`
- `content`, which on attachments and comments is the containing content's ID
- `macro`, for pages using a macro

Her three lists map to `macro`, `mention`, and `content` combined with `type = comment`.